The 1-hour limit is fixed for sandboxes of self-hosted Claude Managed Agents on Kubernetes and Docker Compose: no setting changes it. After about 1 hour the sandbox, where the agent works and keeps its files, is stopped, and this happens even if a turn is in progress. The turn doesn't end there. It carries on in a new sandbox, and your client receives no event telling it that the switch took place.